Bring Your Own PIN stays off in the Zoom Cobrowse SDK unless the JSON Web Token asks for it. A token payload that leaves out the relevant field, or sets it to `0`, does not enable the feature, while a payload that sets it to `1` does. The Zoom plugin's cobrowse guide names this optional payload field `enable_byop`.